**I'm maintaining an MCP server on v1 of the TypeScript SDK. I assume I hand `registerTool` the Zod schema itself and don't convert it to JSON Schema first. Is that right?**

Yes. Anthropic's mcp-builder guide for Node/TypeScript (in the anthropics/skills repository, covering v1 of `@modelcontextprotocol/sdk`) says `inputSchema` must be a Zod schema object, not a JSON schema. Its sample tool builds the input with `z.object`, gives every field a `.describe(...)` text, and closes the object with `.strict()`, which forbids extra fields. Here it is reduced to one field:

```typescript
const UserSearchInputSchema = z.object({
  query: z.string()
    .describe("Search string to match against names/emails")
}).strict();
```

That object then goes straight into the tool's config as `inputSchema: UserSearchInputSchema`.